A bookkeeping app lets users upload a spreadsheet and ask several follow-up questions about it. In the first request, Claude cleans the data with the code execution tool and saves a tidy file. The developer wants the next request to pick up that file instead of redoing the cleanup.

Container reuse on the Claude API covers this. The code execution tool runs code in a sandboxed container on Anthropic's infrastructure, and a container can carry state from one request to the next. Extract `container.id` from the response and pass it to subsequent requests. Files in the container are preserved. Python variables are preserved too when programmatic tool calling is used, the feature in which Claude composes tool calls into a script that runs in the container. Containers persist for 30 days.